Scrolling through git history, a developer on a hotel-booking chatbot finds a commit titled "add tests". He is about to change the Claude prompt and wants to know which part of the app was measured and how well it scored then. The title tells him neither.

When `/claude-api build-eval` stores an eval, the commit message should name two things: the flow and the baseline score. The flow is the name used in the artifact directory `.claude/hillclimb/<flow>/`. The baseline score is the number the app earned on the full input set before any change. For a made-up flow called `booking-chat` with a made-up score, the commit could look like this:

```bash
git commit -m "Add booking-chat eval, baseline score 0.78"
```

The commit comes after staging the eval files and writing the `.gitignore` lines.